**Where should a research agent put findings it won't need for hours?**

*My Claude research agent gathers facts early in a long session and only uses some of them much later. Holding all of it in the prompt crowds out the current step. Options?*

Move those findings into files with the Claude API memory tool. The pattern is called just-in-time context retrieval: the agent records what it learns in memory files, then reads a file back at the moment the work calls for it. Nothing requires loading all the relevant material up front.

For your agent, early findings sit under `/memories` while the active context holds the step in progress. That suits long-running sessions that would otherwise overwhelm the context window. Your application supplies the storage and executes each file operation that Claude requests.